**Seeing how often Claude Enterprise members hit their caps**

*Is there any report showing how frequently my people run into their spend limits on Claude Enterprise? A friend at another company says theirs shows much less detail than I was told to expect.*

Yes. At the top of Organization settings > Usage there is a view named "Blocked by a spend limit," which shows how often members reach their spend limits.

The difference your friend noticed may come from seat type. "Blocked by a spend limit" is built for usage-based Enterprise plans. An organization without usage-based seats gets a reduced version that shows only how many members are blocked or near their limit right now.